**Q: I finished the recovery reinstall of `cma-sandboxes` on GKE after `v1alpha1` disappeared. Am I done? I also see volumes I can't account for.**

One step remains. Objects that existing Claude Managed Agents sandboxes own still name the old Agent Sandbox API version in their owner references. Until that changes, Kubernetes leaves a volume or a Secret behind when it deletes the sandbox. Patch them to `agents.x-k8s.io/v1beta1`:

```sh
for object in $(kubectl -n cma get pvc,secrets,pods,services -o jsonpath='{range .items[?(@.metadata.ownerReferences[0].apiVersion=="agents.x-k8s.io/v1alpha1")]}{.kind}/{.metadata.name} {end}'); do
  kubectl -n cma patch "$object" --type=json -p '[{"op":"replace","path":"/metadata/ownerReferences/0/apiVersion","value":"agents.x-k8s.io/v1beta1"}]'
done
```

The unexplained volumes may be leftovers. A volume whose sandbox was deleted before this patch ran stays until you delete it yourself. Find those by comparing the two lists:

```sh
kubectl -n cma get pvc
kubectl -n cma get sandboxes
```